**Anthropic's October 2026 GSA Agreement: Discount, Products and Eligible Governments**

On October 27, 2026, Anthropic announced a new agreement with the General Services Administration, usually abbreviated GSA. The agreement gave government agencies 40% off Claude, Anthropic's AI product line.

The discount names three offerings:

- Claude Enterprise
- Claude for Government
- the Claude API

One rate, 40%, was stated for all three. An agency using the Claude API and an agency using Claude Enterprise were therefore described as receiving the same percentage reduction.

The agreement is with the GSA, and its eligibility reaches across several levels of government. Anthropic stated that the discount extends to state, local, tribal, and territorial governments. A city, a state, a tribal government or a territory falls within the groups that the announcement listed.

The terms also address how agencies pay. Government agencies aren't bound by a minimum spend commitment under the agreement, and they can pay for the Claude usage that they consume. Anthropic's stated reason that this matters is that agencies can start without a large upfront commitment.

Taken together, these three points answer the basic questions about the October 27, 2026 agreement: what is discounted (three Claude offerings, by 40%), who beyond the GSA's agreement itself is included (state, local, tribal, and territorial governments), and what an agency must promise to spend (no minimum amount).